**Docs-writing agent, plugin-dev template: what sets it off?**

Two situations do. The documentation agent template in the agent triggering guide of plugin-dev, a toolkit for building Claude Code plugins, exists to write or improve documentation for code, especially APIs. Its "Explicit doc request" scenario applies when the user asks for docs on something specific, such as a function, an endpoint or a module. Its "Proactive docs for new API surface" scenario needs no request: it applies when the assistant has just added API endpoints or public functions that have no docstrings. The template's body section reads:

```markdown
## When to invoke

- **Explicit doc request.** The user asks for documentation for a specific surface (function, endpoint, module).
- **Proactive docs for new API surface.** The assistant has just added new API endpoints or public functions without docstrings.
```